**Why Anthropic Human Review can return after you remove your bucket**

Anthropic Human Review can switch back on when a workspace stops using your own Amazon S3 bucket under the Enterprise Frontier Safeguards (EFS) beta. In the Claude Console, removing the bucket means saving a different card in place of **Enterprise Frontier Safeguards** on the workspace's Data retention page. Re-enabling review is the default behavior of the card labeled **Anthropic managed**, so expect it if that is the card you choose.